A team running a long market-research agent totals `usage.output_tokens` across responses to estimate what each report costs. The agent has compaction enabled and consults an advisor tool, and the team suspects some model work is missing from the total.

They are right. In a Claude API response, both `usage.output_tokens` and `usage.output_tokens_details.thinking_tokens` (the portion spent on Claude's reasoning) leave out three kinds of other model calls: compaction summaries, advisor calls, and attempts made before a server-side fallback. Those calls are reported as entries in `usage.iterations`.

The team's cost tracker should read `usage.iterations` as well as the top-level counts to see that work. One limit remains: entries in `usage.iterations` have no thinking count of their own, so the tracker cannot read a thinking figure for a compaction summary, an advisor call, or an attempt before a fallback.